**An access error in the browser**

Nadia, a technical writer, uses claude.ai and wants the plugins her engineering colleagues keep on the company's self-hosted GitHub. She adds their catalog and gets a GitHub access error. Her first thought is to ask IT to unblock the server.

The catalog is a plugin marketplace hosted on GitHub Enterprise Server (GHES). When adding a GHES marketplace from claude.ai produces a GitHub access error, it means Nadia's own GitHub Enterprise account isn't connected yet. Connecting that account is the step she's missing.

A request to IT would make sense for the other GHES failure. If adding the marketplace from its GHES URL had returned a policy error, that would mean her organization restricted marketplace sources, and an admin would need to add a `hostPattern` for the host.